A new Claude API integration should use a key bound to an identity, so that the key ends when its owning person or service account does. Personal keys and service account keys behave that way. The Developer API key type that represents nobody is the workspace key, now legacy. It is confined to the workspace it was made in, and archiving that workspace shuts it off.